**List of exit conditions for a loop with background tools?**

`run_loop`, the main function of Anthropic's Python tutorial for async tools on the Claude Messages API, returns normally in three situations:

1. `stop_reason` is something other than `tool_use` or `end_turn`, for example `max_tokens`. That response is left out of `messages`.
2. Claude ends its turn and no tool call is running.
3. Claude ends its turn while a call is running, and no running call finishes within 30 minutes.

If a call does finish inside those 30 minutes, the loop sends its final result (a late result) and keeps going. The first condition is checked like this:

```python
if response.stop_reason not in ("tool_use", "end_turn"):
    print(f"Claude stopped early: {response.stop_reason}")
    return
```